**Federation issuers in `inline` mode when an issuer URL is shared**

A federation issuer in `inline` mode holds a Kubernetes cluster's JWKS, its set of token-signing public keys, pasted directly into the Workload Identity Federation (WIF) configuration for the Claude API. Anthropic compares the issuer's `issuer_url` with the token's `iss` claim and never tries to reach that URL. When several clusters report the same issuer URL, each cluster's JWKS should be registered as its own federation issuer. Every federation rule is then bound, through its `issuer_id` (`fdis_...`), only to the issuer of the cluster it is meant for.